A restaurant group owner dictates one loose sentence: "every Monday, sales by location versus last year, AR aging, and labor percent." Several separate decisions are hidden in it, and they have to be pinned down before any numbers can be pulled.

The report-builder skill in Anthropic's Small Business plugin has Claude resolve such a description into a spec, a structured definition in the format of `reference/report_spec.md`. The spec has five fields. Metrics are each named with a formula and a source. Grouping is by location, product, customer, channel or rep. Comparison is against the prior period, last year or a target. Period is the window that each run covers. Cadence is one-off, weekly, monthly or quarterly. In the owner's sentence, "by location" supplies the grouping, "versus last year" the comparison, and "every Monday" a weekly cadence.